**Isn't the MCP Events Extension still just an early draft? A colleague told me nobody owns it yet.**

Your colleague is mistaken on both counts. The Events Extension for the Model Context Protocol (MCP) is specified in SEP-3415, and the MCP Tasks and Events Working Group shows it with the status Final among its active work items. It also has a named champion: Peter Alexander, who is @poita on GitHub and serves as a lead of the working group. The extension's repository is modelcontextprotocol/ext-events.